**Q: I'm picking an operating system for hosts that will run self-hosted Claude Managed Agents workers with memory stores. Is any OS off the table, and why?**

Windows is. Memory stores in self-hosted sandboxes (beta on the Claude API) need a POSIX filesystem, and Windows hosts are not supported. The cause is specific: the worker, which is the process that downloads each store and syncs the agent's edits, requires the `O_NOFOLLOW` flag when it opens memory files.

Among POSIX hosts, Anthropic recommends a case-sensitive filesystem. A Mac can serve as the host, but its volumes are case-insensitive by default, and it needs its own setup to get a writable `/mnt/memory` directory.